**Can Claude search Pipedrive through the connector, leads included? I believe there's a tool for that.**

Yes. The Pipedrive connector for Claude lists four search tools in its Claude marketplace entry: `searchDeals`, `searchLeads`, `searchOrganization` and `searchPersons`. Note that the organisation one is spelled in the singular while the other three are plural. Leads are handled by three listed tools in total. Besides `searchLeads` for finding them, there is `convertLeadToDeal` for turning a lead into a deal and `getLeadConversionStatus` for retrieving the status of a lead conversion.